# Migration checklist: from thinking budgets to adaptive thinking on the Claude API

Use this checklist when a raw HTTP integration with the Claude Messages API moves from an older Claude model to a current one. Extended thinking has two request styles: a fixed token budget, and adaptive thinking, which takes no budget.

**1. Find the old style.** Models that predate Claude Opus 4.6 and Claude Sonnet 4.6 enable thinking with a budget of at least 1024 tokens that stays below `max_tokens`:

```json
"max_tokens": 16000,
"thinking": {"type": "enabled", "budget_tokens": 8000}
```

Leave this in place for any traffic that stays on those older models.

**2. Check how the target model treats `budget_tokens`.** Claude Opus 4.6 and Claude Sonnet 4.6 mark it as deprecated. Claude Fable and Mythos 5/5.1/5.2, Claude Opus 4.7 and later, and Claude Sonnet 5 and later have removed it and answer with a 400 if it is sent.

**3. Switch the mode.** For Fable and Mythos 5/5.1/5.2, Opus 4.6 and later, and Sonnet 4.6 and later, the recommended setting is `"thinking": {"type": "adaptive"}`. Make the change on the two 4.6 models as well, since the budget is deprecated there.

**4. Send a test request.** POST to the Messages endpoint with the content type, API key and API version headers:

```bash
curl https://api.anthropic.com/v1/messages \
  -H "Content-Type: application/json" \
  -H "x-api-key: $ANTHROPIC_API_KEY" \
  -H "anthropic-version: 2026-10-21" \
  -d '{
    "model": "claude-opus-5-6",
    "max_tokens": 16000,
    "thinking": {"type": "adaptive", "display": "summarized"},
    "output_config": {"effort": "high"},
    "messages": [{"role": "user", "content": "Is 1,001 a prime number?"}]
  }'
```

If this request to Claude Opus 5.6 returns a 400, check first for a leftover `budget_tokens` field.